**Q: My understanding is that when `/math-proof:siege` has already certified its goal twice, the ending skips refining and selecting. Correct?**

Yes. In the math-proof plugin's siege skill, that case gets the SHORT proof tail, the shorter form of the closing phase after the rounds. It has a draft, no refine step and no select step, then a commit wave and finalize. The commit wave, normally a batch of parallel workers, consists of a single query: DIR/r3_verify.md, where DIR is the run directory. That file asks a worker to check the draft proof step by step. Because no select judge runs to write it, the orchestrating session builds r3_verify.md itself through shell concatenation, and no r3_q files (the other commit-wave queries) are written.